**Q: Getting 429s and the occasional 503 from the Safety Cases API. Retry or fix something?**

Retry later. That is the response to either a 429 or a 503 on a Safety Cases API request. One extra step applies if you are on Claude Platform on AWS or Claude Models on Google Cloud (Anthropic managed): message reads, which are requests to read a flagged message, have a rate limit, and you should keep your reads within it. Watch for a 503 that keeps coming back on a message read, too. In that case, check the workspace's customer-managed key if it has one.